**Q: We think a token for our Claude Enterprise MCP tunnel leaked. I assume the regular removal steps are the fix? Separately, we want to retire one of two clusters on another tunnel.**

The standard removal procedure fits neither case. When you suspect a compromise, follow the procedure for responding to a compromised MCP tunnel instead of the ordinary removal.

For the second tunnel, the other cluster will go on serving it, so use the procedure for removing one cluster or host. Full removal includes archiving the tunnel, which is permanent and disconnects the tunnel's clusters and hosts, so it would cut off the cluster you intend to keep. Use the standard four-step removal when you are retiring the whole tunnel and have no suspicion of compromise.